**I saw a 300K output figure for Claude Opus 4.6, but my regular Messages API calls top out at 128K. What am I missing?**

The two numbers belong to different APIs. On the synchronous Messages API, the maximum output of Claude Opus 4.6 is 128K tokens. The 300K limit is a beta feature of the Message Batches API, and it requires this beta header:

```
output-300k-2026-03-24
```

To get the longer output, submit the work as a batch and include that header. The feature is not exclusive to Claude Opus 4.6. On the Message Batches API, the same header supports up to 300K output tokens on Claude Opus 5.5, Claude Opus 5, Claude Sonnet 5.5, Claude Sonnet 5, Claude Haiku 5.5, Claude Opus 4.8, Claude Opus 4.7, and Claude Sonnet 4.6.